# Design note: a quarterly plugin adoption export

**Goal.** Export plugin usage per RBAC (role-based access control) group for a quarter from the Claude API endpoint `GET /v1/organizations/analytics/plugins`, without miscounting.

**Range bounds.** The export sends `starting_date` with an explicit `ending_date`. The end is an exclusive UTC date in YYYY-MM-DD form, so the first quarter of 2026 ends at `2026-04-01`. The parameter works only with `starting_date`, cannot lie after today, and cannot be more than 366 days past the start, which leaves ample room for a quarter. An open-ended run is also safe to paginate: an omitted `ending_date` becomes today, fixed when the first page is served and kept for the rest of the sequence.

```http
GET /v1/organizations/analytics/plugins?starting_date=2026-01-01&ending_date=2026-04-01&group_by[]=rbac_group_id&limit=1000
```

**Paging.** `limit` ranges from 1 to 1000 and defaults to 100; the export uses the maximum. Each later call passes the previous response's `next_page` value as `page` and treats it as opaque.

**Aggregation across days.** The export leaves this to the API. Over a range, the endpoint sums addable counters but does not sum a distinct count where double-counting could result. A field's range value is either recomputed exactly over the window, approximate (typical error under 2%), null, or an exact per-day sum for creation-event counts whose daily values cannot overlap. The schema therefore permits nulls.

**Aggregation across groups.** The export does not total the group rows. A user is attributed to every group they held at any point during each covered UTC day, so group rows overlap and can add up to more than the organization's figures. Organization totals come from a separate ungrouped request.